Leila's alert forwarder writes "handled by Claude" to her team's log as soon as its send call returns. A colleague notices that these lines appear while Claude is still busy with something else.

The log line claims more than the call guarantees. Her forwarder is a Claude Code channel, an MCP server that pushes events into a session; the feature is in research preview and needs explicit enabling in Team and Enterprise organizations. Claude Code doesn't acknowledge channel notifications. The `await` on `mcp.notification()` resolves when the message is written to the transport, not when Claude has processed it. Her TypeScript should treat the return that way:

```ts
await mcp.notification({
  method: 'notifications/claude/channel',
  params: { content: 'disk usage at 95% on db-1' },
})
// written to the transport; Claude may not have processed it yet
```

For real confirmation, she can track event state and expose a reply tool that Claude calls.